**My coworker says that when Claude Fable 5 launched, every plan got it in full straight away, subscriptions included. True?**

Your coworker is mistaken about subscriptions. At announcement, Anthropic said Claude Fable 5 (`claude-fable-5`) was fully available in two places: the Claude API and consumption-based Enterprise plans. Subscription plans were to get the model in stages, and Anthropic's announcement of Fable 5 carried the schedule for that rollout. A developer calling the Claude API had full availability at announcement, while a subscriber's access depended on the staged schedule.